Seeing `invalid_grant` as the `answer` in a session's deployment log is what a Keycloak administrator wants in one specific test of a realm for self-hosted Claude Managed Agents grants. In that test, a value on the **Advanced** tab of the deployment's client has been altered on purpose before the test agent's tool call. The setting is **Custom audience mapping**, which normally points to the realm's issuer URL. A different log result is a failed test: fix the check, then repeat every test.